`/triage-nda` is the Legal plugin's command for rapid pre-screening of non-disclosure agreements (NDAs). When an NDA comes in, the command places it in one of three categories: standard approval, counsel review or full review. Legal is a Claude marketplace plugin for in-house legal teams, and its listing says that licensed attorneys should review all of its outputs.